**Python function for the size Claude resizes to?**

*Need exact dimensions. Long side capped at max edge, done?*

Not done: that skips the visual token limit. A standard-tier Claude model turns 1920×1080 into 1456×819, not 1568×882, and the wrong size throws every coordinate noticeably off. Anthropic's reference implementation applies both limits. For high-resolution-tier models, pass `max_edge=2576` and `max_tokens=4784`.

```python
import math


def count_image_tokens(width: int, height: int) -> int:
    return math.ceil(width / 28) * math.ceil(height / 28)


def resized_size(
    width: int,
    height: int,
    max_edge: int = 1568,
    max_tokens: int = 1568,
) -> tuple[int, int]:
    def fits(w: int, h: int) -> bool:
        return (
            math.ceil(w / 28) * 28 <= max_edge
            and math.ceil(h / 28) * 28 <= max_edge
            and count_image_tokens(w, h) <= max_tokens
        )

    if fits(width, height):
        return (width, height)
    if height > width:
        resized_h, resized_w = resized_size(height, width, max_edge, max_tokens)
        return (resized_w, resized_h)

    aspect_ratio = width / height
    lo, hi = 1, width
    while lo + 1 < hi:
        mid = (lo + hi) // 2
        if fits(mid, max(round(mid / aspect_ratio), 1)):
            lo = mid
        else:
            hi = mid
    return (lo, max(round(lo / aspect_ratio), 1))
```

It returns the dimensions before padding, and images that already fit come back unchanged.